**Q: Our inference goes to our own cloud provider, so why does Claude Desktop on 3P keep contacting `downloads.claude.ai`? Can a setting make that host unnecessary?**

On devices that use the standard installer, Claude Desktop on third-party (3P) needs `downloads.claude.ai` allowed whatever your settings are. The host serves two kinds of content:

* The VM workspace bundle and the Claude CLI binary, which the app fetches in the background or at session start
* The Claude Code model catalog, which is signed picker metadata that the app polls every 5–15 minutes

The catalog polling is one reason for the repeated requests in your logs. Your choice of inference provider doesn't change this requirement, so keep the host on the perimeter firewall allowlist for standard installs.